**Q: I saw a Claude Code dynamic workflow that fact-checked an investor update with verifier and skeptic agents. I don't write investor updates, so is that setup any use to me?**

Very possibly. The pattern is called fan-out plus adversarial verification, and it has four steps: extract the claims, verify them in parallel with one subagent per claim, have skeptic agents challenge the verdicts, and compile a report. A dynamic workflow runs those steps from a JavaScript script that Claude writes.

It works on any problem where claims must be checked against sources, including reports, marketing copy and documentation. The structure also carries beyond fact-checking, to content migrations, triage queues and problems where many things have to be ranked by judgment.